Tom, a finance analyst, has worked through every change to his team's Cowork plugin and now needs a single file that he can install.

Once all customizations are applied, the cowork-plugin-customizer skill in Anthropic's knowledge-work-plugins repository has Claude package the plugin as a `.plugin` file. The file is a zip of the plugin directory, leaving out the `setup/` folder because it is no longer needed:

```bash
cd /path/to/plugin && zip -r /tmp/plugin-name.plugin . -x "setup/*" && cp /tmp/plugin-name.plugin /path/to/outputs/plugin-name.plugin
```

The command moves into the plugin directory, zips its contents into `/tmp/` while `-x "setup/*"` excludes the setup files, and copies the result to the outputs folder. Claude then presents the `.plugin` file to Tom so he can install it directly.